The owner of an embroidery shop wrote a script so that Claude Opus 5.5 could load stitch patterns through the machine's desktop software. Two cases currently produce a silent no-op: a click aimed beyond the edge of the screen, and a scroll that the windowing system refuses to perform.

With the computer use tool (`computer_toolset_20260801`), the script runs every action itself, so it is also what tells Claude about trouble. Both cases call for the same reply: a `tool_result` with `is_error: true`, the usual `"toolset_name": "computer"`, and a message stating what went wrong. For the click outside the display bounds, the block could read:

```json
{
  "type": "tool_result",
  "tool_use_id": "toolu_01Kf7k2WpB4zQx6sC9dR3hTf",
  "toolset_name": "computer",
  "content": "Error: Coordinate (1900, 300) is outside the display bounds.",
  "is_error": true
}
```

For the scroll that couldn't run, only the ID and the wording change. The result travels back in a user message.